Two friends compare notes after both fail to automate their Claude spending reports. One builds a houseplant-care app alone with an individual Claude Console account. The other works at a catering business on the claude.ai Team plan.

Both are after the Admin API, which includes the legacy Usage and Cost API for usage and cost reports, and each has hit a different limit.

An individual Claude Console account can't create an Admin API key. The app builder must first set up an organization on the Organization settings page of the Claude Console, at `platform.claude.com/settings/organization`.

For the caterer's developer, the Admin API isn't available to organizations on the claude.ai Team plan. If the catering company also has a Claude Console organization, though, the developer can use the Admin API with that organization.